The terms *stop* and *signal* sort limits on slow Claude API tasks by who acts on them. A stop is applied from outside the model, either by the application's code or by the API, and the model cannot see it. `max_tokens` and a task timeout belong to this group. A signal is a count shown to the model so that it can pace its own work, and nothing enforces it. The elapsed time displayed during a task is one example.